`session.status_idle` followed by `session.status_running` is the status change that triggers a new attempt to connect to a failed Model Context Protocol (MCP) server in Claude Managed Agents (beta). The retry comes on the next such transition after a connection or authentication error. How to react to the error is the developer's decision: block further interaction, trigger a credential rotation, or allow the session to carry on without that server's tools.